**Web search for chats, but not for coding**

Engineering manager Bilal wants Claude's coding sessions to work from the repository without searching the web, while ordinary chats keep searching. A few laptops run old releases.

In Claude Desktop on third-party (3P) deployments, each entry of `disabledBuiltinTools` (since 1.2581.0) has a required `tool` string and an optional `surfaces` array saying where the tool is blocked: `claude` or `code`, the two parts of the app. Left out, it means both.

```json
{
  "disabledBuiltinTools": [
    { "tool": "WebSearch", "surfaces": ["code"] },
    { "tool": "mcp__none__none" }
  ]
}
```

Only `WebSearch` and `WebFetch` can have surfaces; any other tool is blocked everywhere. The second entry protects the old laptops. Older versions ignore an entry with surfaces and leave its tool on, but they turn every tool off if every entry has surfaces. A plain entry such as `mcp__none__none`, a name no tool has, prevents that.